To judge whether Claude Opus 5.5 is likely to know a topic well, a developer compares the topic's date with the point up to which the model's knowledge is most extensive and reliable. For this legacy model, released on September 22, 2026, that point is June 2026. Anthropic calls it the reliable knowledge cutoff, and the model's training data cutoff is the same month.